The sample Skill in the research-agent example of Anthropic's "Skills explained" guide is written for the Google Drive of a made-up company, Meridian Tech. It documents the Drive's top-level folders, such as `/Strategy & Planning/` and `/Research/`, and its file naming conventions, then gives Claude four search practices:

```markdown
## Search Best Practices

1. **Start broad, then filter** - Use folder context + keywords
2. **Target document owners** - Sales materials from Sales/, not root
3. **Check recency** - Prioritize documents from last 6 months for current strategy
4. **Look for "source of truth"** - Files with `_FINAL`, `_APPROVED`, or in `/Archives/Official/`
```